# How to write a follow-up email the way the Brand Voice example does

Tribe AI's Brand Voice plugin for Claude Cowork includes before-after-examples.md, a reference file of the brand-voice-enforcement skill. Its follow-up email sits among several illustrated content types, including a cold outreach email, an enterprise proposal executive summary and a LinkedIn post. These steps trace what the follow-up rewrite does.

1. Remove the empty opener. The generic draft says "Just following up on my previous email." The file applies the principle "Add new value each touch", which rules out empty follow-ups.

2. Bring something new. The enforced version announces a Q4 benchmark report on enterprise sales velocity and lists three insights from it. The report belongs to the file's fictional company.

3. Let the material establish expertise. The annotations mark the rewrite as Confident, a voice attribute, because sharing proprietary insights positions the sender as an expert.

4. Offer two paths without pressure. The rewrite closes like this:

```
Happy to walk through how these benchmarks compare to your team's numbers.
The report is attached if you'd rather dig in yourself first.
```

The recipient can take a call or read the attached report independently, and the annotations label this choice Approachable.

5. Hold the tone in the middle. The example rates energy, one of the file's tone settings, as medium, meaning informative and not pushy. Formality is also medium, meaning professional but not stiff.